A travel-itinerary builder lets an agent go back and forth with Claude many times while it assembles a two-week trip. The developer notices that request bodies grow with every step, and so does the pause before the first word of each reply.

Message threads address both symptoms. They launched in beta on the Messages API on November 2, 2026, aimed at long conversations and agent loops, which got smaller requests and a lower time to first token. The API kept the conversation on the server, so later requests sent only new messages. Turning the feature on took this beta header:

```
message-threads-2026-08-12
```

Availability covered the Claude API, Claude Platform on AWS, Claude Models on Google Cloud (Anthropic managed), and Claude in Microsoft Foundry. A thread expired 5 minutes after its last request.